When Westlaw Deep Research fails, or when a user has questions about access, Claude is instructed by the CoCounsel Legal plugin's `cocounsel-legal:deep-research` skill to pass on a set of help details. They include the subscription requirement (a CoCounsel Legal subscription, with the MCP connector enabled on the account) and Thomson Reuters' policies on privacy (https://www.thomsonreuters.com/en/privacy-statement.html), terms (https://www.thomsonreuters.com/en/terms-of-use.html) and accessibility (https://www.thomsonreuters.com/en/policies/accessibility.html). The contact to give for support, including entitlement and access questions, is cocounselsupport@tr.com.